**What is Craft.io, and what does it have to do with Claude?**

Craft.io is a product management platform with a listing in the Claude marketplace at claude.com/marketplace/plugins/craft-io. The integration connects Claude directly to your own Craft.io data so that you can manage the end-to-end product lifecycle from a conversation with Claude. The listing names five parts of that lifecycle: the backlog, PRDs (product requirements documents), customer feedback, roadmaps and strategic OKRs (objectives and key results). The connection runs through the Craft.io MCP server, which supplies the tools Claude uses to work with those records.